**basic-host in the `modelcontextprotocol/ext-apps` repository**

basic-host is a test host for developing MCP Apps, the interactive UIs served by Model Context Protocol servers. A host is the application that renders such a UI. It ships in the `modelcontextprotocol/ext-apps` repository under `examples/basic-host`. On macOS/Linux, set it up and start it like this:

```bash
git clone https://github.com/modelcontextprotocol/ext-apps.git
cd ext-apps/examples/basic-host
npm install
npm start
```

Then open `http://localhost:8080` to use the test interface.